**Worked example: three status checks with the Discord plugin**

Suppose a developer installs the Discord plugin from Anthropic's claude-plugins-official repository and runs `/discord:configure` with no arguments at three points during setup. Each time, the skill has Claude read two files in `~/.claude/channels/discord/`, namely `.env` for `DISCORD_BOT_TOKEN` and `access.json` for the access policy, and report five things: whether the token is set, the DM policy with a one-line explanation, the allowed senders, the pending pairings, and how many guild (server) channels are opted in.

**First run.** The server has never started, so the directory doesn't exist. The skill counts this as "not configured" and raises no error. The token shows as not set, and the defaults apply: `dmPolicy: "pairing"` with an empty allowlist. The closing advice is to run `/discord:configure <token>` using a token from the Developer Portal.

**Second run.** A token has been saved, and it appears as its first 6 characters, masked. The policy remains `pairing` and nobody is allowed, so the next step is to DM the bot, which captures the developer's own ID, and approve the code it returns with `/discord:access pair <code>`. A pairing still awaiting approval would be listed with its code and display name.

**Third run.** One sender is now allowed, counted and listed by display name or snowflake (Discord ID). The report says the setup is ready and the developer can DM the bot to reach the assistant. The skill also has Claude state who is on the list and ask whether that is everyone. If the answer is yes while the policy is still `pairing`, Claude proactively offers `/discord:access policy allowlist`, which stops anyone else from triggering pairing codes.